**`sshHostCommands` is in our server-managed settings, but nobody sees it. Why?**

*Other keys arrive that way, so I expected this one would too. Mixed fleet of Macs, Linux, and Windows.*

Claude Desktop ignores `sshHostCommands` when it comes from server-managed settings. The key, which lets users create a remote machine with your command-line tool, has to be set on each computer, in Claude Code's mobile device management (MDM) policy or in the managed settings file. If the MDM policy sets any policy key, Desktop by default ignores the SSH keys in the file, so use the policy there.

Give the program's full path in `command`. For your mixed fleet, deploy two entries: one to the Windows computers and a separate one to macOS and Linux.